Fifteen minutes of open Q&A and a live demo of a single launch, followed end to end, were both part of the format that Anthropic announced for a one-hour webinar set for December 17, 2026. In Anthropic's words, "One launch gets a full demo, with 15 minutes of open Q&A." The event was the "Claude Rearview Roadmap Review: December 2026".